Telling TRES Finance which sub-transactions a new rollup rule should aggregate takes a two-level camelCase object. The matching fields go inside a nested `rule`: the integer `internalAccountId`, then `assetId`, `platform`, `balanceFactor`, `fees` and filters like `methodIds`. Beside it, at the outer level, sit `name`, `interval` and `createdBy`. A daily gas rollup for one wallet looks like this:

```json
{
  "name": "ETH outflow gas — wallet-1 (daily)",
  "interval": "DAY",
  "createdBy": "AI",
  "rule": {
    "internalAccountId": 123,
    "assetId": "ethereum_native",
    "platform": "ETHEREUM",
    "balanceFactor": "OUTFLOW",
    "fees": "ONLY",
    "methodIds": ["0x573ade81"]
  }
}
```

Each such object is one entry passed to the `createSubTransactionRollupRules` mutation, as documented in the TRES Finance plugin's tres-rollup-rules skill for Claude Code.